# Two Async Multi-Agent Patterns in the Claude Cookbook

Several Claude agents can work at the same time only if they have a way to talk to each other and a way to start and stop. The Claude Cookbook recipe "Async multi-agent orchestration," published June 8, 2026 and written in Python, isolates those mechanics. It shows the shape of the two orchestration patterns behind the multi-agent results in the Claude Opus 4.8 system card.

The first pattern is a **fixed N-agent team**: a set number of agents that exchange peer messages through a shared hub, an object that holds an inbox for each agent. The second pattern is **async subagents**, which are spawned dynamically instead of being set up in advance.

Both patterns share one messaging vocabulary. Every agent receives the same two tools, collected in a list:

```python
BASE_TOOLS = [SEND_MESSAGE, WAIT_FOR_MESSAGE]
```

`send_message` delivers text to other agents, and `wait_for_message` blocks until a message comes in.

The recipe deliberately has no domain task such as research or coding. What remains is the messaging and subagent machinery, which lets a developer observe exactly which tools fire and in what order before substituting their own tools and task.

The fixed-team example shows how small the exercise is. Three agents take part, one lead and two helpers, and each has a one-line persona. Their system prompts come from one template:

```python
TEAM_SYSTEM = "You are {name}, one of 3 agents working together (peers: {peers})."
```

The agents have no domain tool. They introduce themselves to one another through `send_message`, after which the lead writes a one-sentence summary and ends the run.